**Two levels of work: the vault and the credentials inside it (Java)**

Handling MCP server credentials for Claude Managed Agents involves a container, called a vault, and the individual credentials stored in it. The Anthropic Java SDK mirrors that nesting in its beta API. Making or archiving the container happens one level up, while adding or rotating a single credential happens one level down. The upper level is `client.beta().vaults()`, with `create` and `archive`. The lower level is `client.beta().vaults().credentials()`, with `create` and `update`.

```java
var vault = client.beta().vaults().create(VaultCreateParams.builder()
    .displayName("Alice")
    .build());
var credential = client.beta().vaults().credentials().create(vault.id(), credentialParams);
```

In this snippet `credentialParams` is a `CredentialCreateParams`.